Writing a profile configuration file for Claude Platform requires knowing its schema, and related questions are how the configuration directory is laid out and in what order credentials take precedence. All three are specified in the WIF reference. WIF is short for Workload Identity Federation, one of three ways to authenticate to Claude Platform. The other two are an API key and an interactive OAuth login, and the right choice depends on the case.